Whether two near-identical functions get merged or a third copy gets written can depend on something outside the task description. On small coding tasks in Anthropic's testing, extending the existing structure, duplication included, was the usual result when a prompt left the owner unnamed or attributed the code to another party. Merging duplicates happened often, with occasional unrequested related fixes, when the prompt handed the code base to the model. The deciding factor for Claude Fable 5.2 is code ownership as the prompt frames it.